**The `traces` object of a new telemetry destination**

The optional `traces` object in a `platform_telemetry_destination_created` activity of Anthropic's Compliance API (`GET /v1/compliance/activities`) holds the destination's settings for traces. `enabled` says whether the destination receives traces. `content_mode` is `"metadata_only"`, or `"content"` when exported spans also carry message and tool content. The optional `max_content_bytes` is the most bytes of content that one exported span keeps; it is omitted when the destination sets no bound and only Anthropic's maximum applies.

```json
{
  "traces": {
    "enabled": true,
    "content_mode": "metadata_only"
  }
}
```